Renée is writing an onboarding guide for the two administrators who will take over her company's Claude Desktop deployment. She wants one paragraph on which people records and company-level settings live with Anthropic.

In an Enterprise Admin Console deployment, Anthropic stores user accounts (name and work email), group membership, and administrator roles. It also stores each request to join the organization and each invitation, including the invited person's email address and role.

Anthropic stores **Organization settings** too, apart from the Claude Desktop configuration, which it holds as well. These include the organization's name and logo, allowed email domains, how people can join, the IP allowlist, session length, and the help contact's name and email address. Single sign-on connections and SCIM connections are stored along with them. Renée can list both groups of data as held by Anthropic.